C2SP tlog-tiles, an open specification, serves a transparency log as signed checkpoints together with static, cacheable tiles of hashes and entries. Anthropic's beta log of Access Transparency events, read through the Compliance API, follows this format. Clients can therefore fetch the hashes and compute every proof themselves, and tooling built for the standard can parse the log's checkpoints, tiles and proofs. The transparency log technique underneath is also the basis of Certificate Transparency and the Go module checksum database.